A recipe app's backend on Azure App Service asks for an identity token so it can reach the Claude API, and the request fails with "resource not found in tenant" and the code `AADSTS50001`.

The backend is using Workload Identity Federation (WIF), where a Microsoft Entra ID token is exchanged for an Anthropic access token. Entra issues a token only when the requested audience, the resource the token is meant for, exists in the tenant as an app registration with a service principal. Here that registration is missing.

The error code depends on where the request went:

- `AADSTS50001` comes from the managed identity endpoints.
- `AADSTS500011` comes from the Entra token endpoint.

The fix is to create one app registration that represents the Claude API audience, along with its service principal. The recipe backend and every other workload in the tenant can then request tokens for that same registration.